**Q: I assumed unused placeholders in a Claude Code skill just vanish, but Claude got a literal `$2` in its instructions. Why?**

The two placeholder types in a skill's `SKILL.md` handle a missing argument differently.

An indexed placeholder, meaning `$N` or `$ARGUMENTS[N]`, is left in the content unchanged when no argument exists at that position. Pass one argument and `$2` stays as the text `$2`, which is what you saw.

A named placeholder, declared in the `arguments` frontmatter list, expands to an empty string when it has no matching argument. With `arguments: [issue, branch]` and only one value passed, `$issue` gets that value and `$branch` becomes empty.

If you want an optional argument to disappear when omitted, declare it by name in `arguments`.